# The anatomy of a Claude Code plugin eval suite

A plugin eval suite is the set of test cases that `claude plugin eval` (Claude Code v2.1.269 or later) runs against a plugin. It is stored as ordinary files, so the cases that `claude plugin eval init` generates can be opened, edited, and extended by hand.

A directory under the plugin's eval directory counts as a case when it holds a `prompt.md`, a `case.yaml`, or both. Each case also needs a grader, which is a pass/fail check on what Claude produced. A grader can be a `graders/<name>.md` file or a `graders:` entry in `case.yaml`. With neither, the case fails to load.

`claude plugin eval init` writes the following layout, and new suites should use it:

```text
my-plugin/
├── .claude-plugin/plugin.json
├── skills/...
└── evals/
    ├── first-case/
    │   ├── prompt.md
    │   ├── graders/
    │   │   ├── criteria.md
    │   │   └── skill-fired.md
    │   └── case.yaml
    ├── ignores-unrelated-request/
    │   └── ...
    └── results/
```

Both kinds of Markdown file split into frontmatter and body. In `prompt.md`, the frontmatter carries the case fields and the body is the prompt. In a grader file, the frontmatter gives the type and options, and the body is the rubric or pattern. In this layout `case.yaml` is optional and serves only for `context.*` fields.

Everything inside a case directory, including `graders/` and fixture files, is part of that case. Related cases are therefore grouped by placing them under a parent directory that is not a case itself.

The `results/` directory differs from its siblings because each run writes to it. Add it to `.gitignore`.